An IT administrator at a school district, Dana, is preparing Zoom access for a colleague who wants Claude to search meetings and read recordings. She needs to know which permissions to grant.

In OAuth these permissions are called scopes, and they are carried on the access token. The zoom-mcp runbook in the partner-built Zoom plugin (Anthropic's knowledge-work-plugins repository) lists five minimum Zoom MCP scopes for its guide:

- `ai_companion:read:search`: search across Zoom Meeting, Zoom Chat and Zoom Doc
- `meeting:read:search`: search and view meetings
- `meeting:read:assets`: view a meeting's assets
- `cloud_recording:read:list_user_recordings`: list all cloud recordings for a user
- `cloud_recording:read:content`: read recording content

Confirming that the token has the correct scopes is the third step of the runbook's preflight checklist. Zoom Docs and Whiteboard are not covered by this list, since each has its own scopes.